# Worked Example: Working Capital and Liquidity with the 3-statement-model Formulas

This exercise applies `formulas.md` from the 3-statement-model skill of Anthropic's model-builder plugin (`anthropics/financial-services`). All figures are illustrative.

**Costs.** Net Revenue is 3,650. The skill forecasts Cost of Revenue, S&M, G&A, R&D and stock-based compensation as Net Revenue times a percentage assumption. At 40%, Cost of Revenue is 1,460, which serves here as COGS (cost of goods sold).

**Balances.** Accounts receivable (AR) moves from 350 to 400, inventory from 180 to 200, and accounts payable (AP) from 100 to 120.

**Plugs.** A plug is the line solved for so that a schedule closes.
- Ending AR = Prior AR + Revenue − Cash Collections, so collections are 350 + 3,650 − 400 = 3,600.
- Ending Inventory = Prior Inventory + Purchases − COGS, so purchases are 200 − 180 + 1,460 = 1,480.
- Ending AP = Prior AP + Purchases − Cash Payments, with the 1,480 carried over from inventory, so payments are 100 + 1,480 − 120 = 1,460.

**Days metrics.**

```
DSO = (AR / Revenue) × 365
DIO = (Inventory / COGS) × 365
DPO = (AP / COGS) × 365
```

These give a DSO of 40 days, a DIO of 50 and a DPO of 30.

**Net working capital.** NWC = AR + Inventory − AP, or 480 now against 430 before. ΔWC, the current figure minus the prior, is 50.

**Liquidity.** Add cash of 300 and current debt of 180. Current assets total 900 and current liabilities 300. The Current Ratio, current assets over current liabilities, is 3.0. The Quick Ratio takes out inventory first: 700 / 300, about 2.33.